One ineligibility covers every sub-feature of Claude Managed Agents (beta), so moving from one sub-feature to another does not avoid it. Outcomes, which let a session keep revising a deliverable against a rubric, fall under it along with the rest. The ineligibility concerns HIPAA: Managed Agents outcomes on Claude Platform are not eligible for HIPAA, and neither is any other part of Managed Agents.